**Testing resources with the MCP Inspector**

The MCP Inspector is a tool, used in a browser, that can test the resources of a Model Context Protocol (MCP) server. Resources are the data that the server exposes to clients. Testing takes two steps. First, run the Python server, here stored in `mcp_server.py`, with this command:

```bash
uv run mcp dev mcp_server.py
```

Second, connect to the inspector in the browser, where the server's resources are listed and can be tried out.